A web developer at a travel agency has only ever typed questions to Claude in a chat window. Now she must make her booking site talk to Claude from code, and she doesn't know how to identify her application, send a first request, or keep a conversation going.

The place to begin is "Accessing Claude with the API," the fundamentals section of the Claude Academy course "Building with the Claude API." It covers five topics: API authentication, basic requests, conversation management, system prompts, and structured output generation. Authentication and basic requests get her site connected, and conversation management addresses keeping an exchange going. System prompts and structured output generation round out the basics.

To follow along she needs Python proficiency, basic JSON knowledge, and an Anthropic API key. The course is marked as retiring soon.